Viewing a Claude Managed Agents session in a browser through the `ant` CLI does not hand credentials to the web page. The browser communicates with one party, the `ant` process running locally, and that process contacts the Claude API on the page's behalf while holding the credentials itself. This arrangement applies to the session viewer launched with `ant beta:sessions connect <session-id> --web`.